Setting a key directly through `os.environ`, as below, is a habit that Anthropic Cookbooks are told to avoid:

```python
os.environ["API_KEY"] = "your_key"
```

The preferred call is `dotenv.load_dotenv()`. A notebook also keeps its model name in a `MODEL` constant at the top, introduces each code block with text, reports what was learned once the code has run, picks meaningful variable names, and reserves comments for why rather than what. These rules make up the Code Presentation guidelines of the cookbook-audit skill in the anthropics/claude-cookbooks repository.